A pet-adoption site runs its profile writer as pods on Google Kubernetes Engine (GKE). The cluster owner would rather not pair every Kubernetes identity with a Google one, yet wants the pods to reach the Claude API with short-lived tokens.

Workload Identity Federation (WIF), in which a workload trades a signed identity token for a short-lived Claude API access token, does not force that pairing. Binding a Kubernetes service account to a Google service account is optional on GKE. A pod can instead mount a projected `serviceAccountToken` volume and rely on the OpenID Connect (OIDC) issuer that belongs to the cluster:

```text
https://container.googleapis.com/v1/projects/PROJECT/locations/REGION/clusters/CLUSTER
```

One difference matters. This issuer URL names one particular cluster, whereas `accounts.google.com` is Google's shared issuer. Setup for this route follows Anthropic's WIF with Kubernetes pattern.